To see how recent span deliveries from the Claude API to an OpenTelemetry endpoint went, retrieve the telemetry destination with the beta request `GET /v1/organizations/telemetry_destinations/{destination_id}`. The last error is in `last_error`, its timestamp is in `last_error_at`, and the timestamp of the last success is in `last_success_at`. All three fields are nested in the `traces` object inside `delivery_health`.